**Q: Do I have to hand-write the JSON tool definition for Claude when I use the MCP Python SDK? If not, where do its fields come from?**

The MCP Python SDK builds the definition for you from three parts of the tool's function:

- The function's name becomes `name`.
- The docstring, the text in triple quotes, becomes `description`.
- The inputs and their type hints become `inputSchema`.

Consider this function:

```python
@mcp.tool()
async def find_available_rooms(
    day: date, hour: int, people: int = 1
) -> dict[str, Any]:
    """Find rooms that are available for one hour and seat enough people."""
    ...
```

Claude sees a tool whose `name` is `find_available_rooms`, whose `description` is that docstring sentence, and whose `inputSchema` lists `day`, `hour`, and `people` under `properties`. To change what Claude reads, edit the matching part of the function.